**Q: I run a little shop and I'd hate for my website to come back sounding all slick and salesy. If I use Anthropic's small-business plugin for a rewrite, is there anything in it meant to keep the pages sounding like me?**

There is. The seo-ai-visibility skill in Anthropic's small-business plugin has a content rewrite guide, and near its top it tells Claude to read the shared voice profile before writing anything in the business owner's name. The stated reason matches your worry: "A page that sounds like a marketing agency wrote it is the exact thing the owner is trying to avoid." The instruction puts reading the voice profile first and the writing second, and it covers anything written in your name.